**Q: Suppose our service briefly can't reach Anthropic's token endpoint two minutes before the federated token runs out. Do Claude API calls start failing right away?**

No. With Workload Identity Federation, the Anthropic SDK trades your identity provider's JWT for a short-lived access token and caches it. At expiry minus 120 seconds it makes an advisory refresh, which is an attempt at a new token exchange. When the token endpoint is unreachable at that point, the SDK keeps serving the cached token, which is good for roughly 90 more seconds.

That tolerance ends at expiry minus 30 seconds. The refresh at that second mark is mandatory, and a failed exchange there produces an error.